A marketing team wants Claude's copy to stick to approved material. That means handling brand guidelines as rules, reproducing approved lines exactly, and drawing customer names, figures and quotes solely from the team's files, with a flag whenever those files fall short of what a piece needs. It also means holding back content from files marked DRAFT or EMBARGOED until the user declares it public, and never posting or sending anything. The place to write all of this down is the instructions of a Claude brand project, which every chat started there uses.